Green ticks and red crosses fill the security overview at a payroll software startup, and a developer plans to add Anthropic's records to it by translating each record's state into success or failure.

For the Compliance API's `org_security_control_attestation_updated` Security posture activity, that translation is wrong. An attestation is a person's statement about a control. It is not the result of a check, so its value says what someone declared rather than what a test found. When mapping the activity to the Open Cybersecurity Schema Framework (OCSF 1.6.0, an open schema for security events), do not map `status` to `status_id`, and do not convert it to any other pass or fail value. Copy it unchanged to `entity.data.status`:

```json
{
  "entity": {
    "uid": "mdm_chat_required_organization",
    "data": { "status": "completed" }
  }
}
```

The overview can then show `completed` as text, labeled as an attested value.